An administrator adds a service account to a single Claude Platform workspace and assumes its reach ends there. It does not: one more workspace is usable by that account, by every other service account, and by each user whose organization role permits API access. Custom Agent Skills uploaded there can be read, used and deleted by any key with access, which rules it out for Skills needing separation. That shared location is the Default Workspace; isolated Skills belong in a dedicated workspace with keys scoped to it.